Is the goal to get responses from Claude, or to administer an organization? That question picks the key type on Claude Platform. An app that summarizes articles by sending them to Claude falls on the first side and uses a Developer API key. Work that manages the organization itself falls on the second side, where the matching credential is an Admin API key.